Fear of unintentionally making a mistake is a large part of how people experience doing their taxes, and Intuit wants to answer it with experiences that help customers "feel much more confident at every step." That account, given in Anthropic's case study about Claude-powered explanations in TurboTax, comes from Intuit's Vice President of AI, Nhung Ho.